**Delete RBAC Group (Claude Platform Organization API)**

Delete RBAC Group is the Claude Platform Organization API endpoint that deletes an RBAC Group, a group of users in the Claude Enterprise tenant, identified by its ID:

```
DELETE /v1/organizations/rbac_groups/{rbac_group_id}
```

A conditional restriction applies to groups provisioned by an identity provider, whose source type is `"scim"`. Such groups cannot be deleted via the API while a directory is connected.